A solar installer's developer is drawing up the setup for a bot that operates a desktop panel-layout program and looks up parts online. The draft puts it on the office manager's everyday PC because the software is already installed there.

Claude Platform's computer use tool suits the job, but it has unique risks distinct from standard API features, and interacting with the internet heightens them. Four precautions are suggested:

1. Run the desktop in a dedicated virtual machine or container with minimal privileges, to prevent direct system attacks or accidents.
2. Keep sensitive data such as account login information away from the model, to prevent information theft.
3. Limit internet access to an allowlist of domains, here the parts suppliers, to reduce exposure to malicious content.
4. Have a human confirm decisions that might have meaningful real-world consequences, and any task requiring affirmative consent.